**Rerunning `claude purge` after picking from the interactive list**

`claude purge`, the Claude Code command that deletes a project's local state, shows an interactive list of projects when you omit the path. If a purge started that way prints `Couldn't delete`, fix the cause or follow the instructions for each listed item, then run the command again with the project's path added. In this example, `~/work/my-repo` is a placeholder for your own project's path:

```bash
claude purge ~/work/my-repo
```